Three file types, .md, .pdf and .png, are the only outputs permitted when Claude makes visual art under one of Anthropic's published skills, and they map onto an order of work. The .md file comes first and holds a written design philosophy, an aesthetic movement for the art to follow. A .pdf or .png canvas comes second and expresses that philosophy visually. Both the sequence and the file limit come from canvas-design in the anthropics/skills GitHub repository.